Plaid, among the connectors that link Claude to outside services, belongs to the Personal Finance feature in Claude. It has its own requirements and limits. The general rule that web connectors are available to all users on Claude, Cowork, Claude Desktop and Claude Mobile therefore doesn't fully describe Plaid, and a person who wants to use it should check what Personal Finance requires.